Operators on a cell leader's floor often pick the catch-all option, or nothing, when logging why a machine stopped. She worries that the catch-all will top the list of causes at the meeting. The daily-production-report skill in the Claude for Manufacturing plugin keeps the reason code `Other` out of every cause ranking.

Before ranking, the skill has Claude count the events and minutes coded `Other` or left blank and state that share as its own finding, as in its example: "18 of 39 events, 46%, carry no usable reason code." Only the named codes are then ranked, with the caveat that the picture is incomplete by that share. According to the skill, a priced table with `Other` in row 1 tells the meeting the plant's biggest problem is a word, and it is the single most common way this report has been wrong.